A freelance translator juggles client calls across the week and is tired of switching windows every time she wants to know what is booked. She already works in Claude and would like it to see her appointments too.

The Google Calendar listing in the Claude marketplace covers this. It connects Google Calendar to Claude so that a user can view their schedule, manage events and coordinate meetings. Its tagline reads "Manage your schedule and coordinate meetings effortlessly."

To set it up, the translator goes to claude.com/marketplace/plugins/google-calendar and selects the "Add to Claude" button, which opens in a new tab. With Google Calendar connected, she can ask Claude to show her the week's schedule, change an event or help arrange a meeting with a client.